**Helm and Docker Compose compared for Claude Enterprise MCP tunnels**

Teams that run an MCP tunnel in Claude Enterprise deploy a set of components called the tunnel stack, and they can do so with either of two tools. The table shows what differs between the tools and what does not.

| Question | Helm | Docker Compose |
| --- | --- | --- |
| Where does the stack run? | On Kubernetes | On a Linux host |
| What did release 3.0.0 first publish? | Helm chart 3 | The reference Docker Compose file |
| How is the release identified? | By chart version, shown by `helm list -n mcp-tunnel` | By image digests in the deployment directory's `.env` file |
| What comes before deploying? | Verifying the release | Verifying the release, with the same step |

**Shared starting point.** Release 3.0.0 came out on December 15, 2026. It was the first time Helm chart 3 was published and the first time the reference Docker Compose file was published.

**Finding the release with Helm.** The lookup applies to an install made with `helm`:

```bash
helm list -n mcp-tunnel
```

The chart version in the output is the name under which the release is listed.

**Finding the release with Docker Compose.** Here the lookup is a comparison instead of a command. Read the image digests (the `sha256:` values) in `.env`, then find the release that published those digests.

**Choosing.** A team whose target is a Kubernetes cluster takes the Helm path. A team whose target is a Linux host takes the Docker Compose path.